**`type` and `key` in the browser use tool**

`type` and `key` are keyboard members of `browser_toolset_20260801`, the Claude API's browser use toolset that your application runs in its own browser. `type` enters the literal string in `text` at the current focus. `key` reads `text` as keys to press: a single key (`"Enter"`), a chord joined with `+` (`"ctrl+a"`), or a space-separated sequence (`"Backspace Backspace"`). Its optional `repeat` runs from 1 to 100 and defaults to 1. This `key` input presses Backspace five times:

```json
{ "text": "Backspace", "repeat": 5 }
```